**Working backwards from a bid deadline**

The grant-rfp-writer skill in Anthropic's Small Business plugin has a go/no-go reference whose third check is compliance mechanics, the procedural side of submitting a grant or RFP response. The reference says these items are not disqualifying in themselves but decide whether the deadline is reachable, and it advises counting backwards from the submission date.

- **The submission deadline.** Note the time zone and the number of working days that remain.
- **Ahead of submission: forms and format.** Identify the required forms and attachments, which ones need wet or electronic signatures, and the format constraints, such as page limits, fonts, margins, file format and file size.
- **Tasks that depend on other people.** The backwards count includes signature routing, a partner's letter of support, and an audit copy someone has to find. A three-week window is therefore not three weeks of writing time.
- **Usually well before submission: the question deadline.** This is the only chance to resolve an ambiguity.
- **On its own date: a pre-bid conference or site visit.** Attendance is sometimes mandatory, and missing it then disqualifies the bidder.
- **Days to weeks of lead time: portal registration.** SAM.gov and several agency systems take that long, and the reference says registration kills more finished proposals than any other compliance item.

This count is done before drafting, as part of the go/no-go decision. The reference regards writing a response the organization is disqualified from as the most common and most expensive failure in this work, with a rejection that arrives unscored. By its account the filter is the skill, the writing is the easy part, and a fast, well-reasoned no is the product that makes 50 bids a week possible.